**Questions and answers on capability fields in the beta Models API**

*Which model lines does the Claude platform's beta Models API name?*

The type `BetaModelLine` identifies a Claude model line. Its values are `"haiku"`, `"sonnet"`, `"opus"`, `"fable"` and `"mythos"`. Further lines may arrive as new values, so a program that branches on the line should have a path for a string outside this list.

*If `web_search` is reported as supported, does any version of the tool work?*

Not necessarily. `BetaServerToolsCapability` has an overall `supported` boolean and one entry per tool, `web_search` and `code_execution`. Either entry is true as soon as the model supports at least one version of the tool, which may be fewer than all versions.

*Which object says whether a model accepts the `compaction` parameter?*

That is `BetaCompactionCapability`. It reports on the top-level `compaction` request parameter, with one entry for each supported `compaction.type` value. Alongside its overall `supported` boolean it has `summarize`, which tells whether the summarize compaction type is supported.

*Is `compact_20260112` part of that object?*

No. Despite the similar name, `compact_20260112` is one of three strategies in a separate object, `BetaContextManagementCapability`. The other two are `clear_thinking_20251015` and `clear_tool_uses_20250919`. That object has its own overall `supported` boolean, and each strategy entry is either null or a `BetaCapabilitySupport`, the small object whose `supported` boolean says whether the model supports the capability.